Screenshots are how the office manager of a landscape architecture practice currently tracks who is near their Claude cap this month. A developer offers to replace them with a terminal printout, one line per person.

Since the practice is on Claude Enterprise, the Spend Limits API supplies each member's effective monthly limit and period-to-date spend. With an Enterprise Admin API key holding `read:spend_limits` in `ANTHROPIC_API_KEY`, the Python SDK's beta namespace does it in a few lines:

```python
client = anthropic.Anthropic()

for effective_limit in client.beta.organization.spend_limits.effective.list(limit=20):
    scope = effective_limit.scope
    if scope.type == "user":
        amount = effective_limit.amount or "unlimited"
        print(f"{scope.user_id}: {effective_limit.period_to_date_spend} of {amount}")
```

A null `amount` in an effective row means no limit, hence the "unlimited" fallback. The values are strings in minor units of the billing currency (cents for USD). `limit=20` sets the page size only, and the loop fetches more pages itself.